Claude's live translation, the feature in which Claude translates out loud between a user and someone who speaks another language, was in beta as of Anthropic's announcement on December 17, 2026. The beta runs on iPhone and Android. It is offered on three plans, which are Pro, Max, and Ultra, and it covers all 50 voice mode languages.